# US claim charting compared with other patent systems

The claim chart in `fto-triage`, a freedom-to-operate triage skill in the ip-legal plugin of Anthropic's claude-for-legal repository, is built on US law. A claim chart lists each element of a patent claim and asks whether a product practices it. Its foundation is the all-elements rule: a claim is infringed only if the accused product practices every element of at least one claim. A product that literally lacks one element does not literally infringe that claim, which is why Claude is told to leave no element out.

The skill warns that this framework does not transfer to other systems, and it lists these differences:

| System | Features the skill names |
|---|---|
| United States | All-elements rule, doctrine of equivalents, prosecution history estoppel, §284/§289 damages |
| Germany | Utility models (Gebrauchsmuster), the Schneidmesser/Kunststoffrohrteil questions for the doctrine of equivalents, bifurcated validity and infringement proceedings |
| China | Utility models (shiyong xinxing), CNIPA examination, different claim construction |
| Japan | Utility models, JPO examination, a narrower doctrine of equivalents |
| Europe (unified patent court) | UPC procedure as of 2023 |

Germany, China and Japan all appear with utility models, while Germany and Japan are also singled out for how they handle equivalents.

Whenever a non-US jurisdiction is in scope, the skill gives Claude this wording for the reader, with the bracket standing for the jurisdiction concerned:

> "This analysis uses the US claim-charting framework. A product manufactured in China and sold in the EU needs CNIPA and EP analysis, not a US claim chart. I can flag the issues a US analysis surfaces, but the infringement and validity calls require [jurisdiction]-specific review."